**`error.details.error_code` in Resumable Messages errors**

`error.details.error_code` holds the specific code in the 400 `invalid_request_error` responses of Resumable Messages, a Claude Platform beta. The codes begin with `resumption_`: `resumption_request_changed`, `resumption_token_invalid`, `resumption_token_unusable` and `resumption_token_required`. When the API can't resume a turn, it returns an error. It doesn't start the turn over.